A junior developer at a tutoring company is asked to retire the agent memories called "User Preferences" on Amazon Bedrock. He is about to put that display name into the request URL and wonders whether it needs URL-encoding.

The beta Archive a Memory Store endpoint for Claude Managed Agents on Amazon Bedrock identifies a store by its ID. A memory store is a named container for agent memories, and the endpoint has exactly one path parameter, `memory_store_id`, a string holding the ID of the store to archive. Such IDs have the form `memstore_...`, for example `memstore_01Wf3kQ8tZxB2mVr7HcJ4aNd`. His request path should look like this:

```
POST /anthropic/v1/memory_stores/memstore_01Wf3kQ8tZxB2mVr7HcJ4aNd/archive
```

Because archiving is irreversible, he should confirm that the `memstore_...` ID belongs to the intended store before sending it.